**I've downloaded and checked `server` and `claude` for Claude Desktop's SSH remote sessions. How do I put them in place on a Linux host?**

Copy both files to a folder on the host that only root can write. As root in that folder, set `HELPER` to the SSH helper version (the remote server's version) and `CODE` to the Claude Code version that you downloaded, then run:

```bash
P=/usr/libexec/claude-desktop-ssh
install -d -m 0755 -o root -g root "$P" "$P/srv" "$P/srv/${HELPER:?}" "$P/ccd-cli"
install -m 0755 -o root -g root server "$P/srv/${HELPER:?}/server"
install -m 0755 -o root -g root claude "$P/ccd-cli/${CODE:?}"
```

On a host with an application allowlist, add both installed files to it. Check owners, modes and checksums as an SSH user before running either program. Claude Desktop runs these copies when `sshHostProgramsPreinstalled` is `true`, which requires version 6.6395.0 or later (6.6395.1 or later on a Mac).